**Q: With Zoom's Cobrowse SDK, the agent joins using the session ID from the `sessionStarted` event, correct?**

No, the agent joins with the PIN. The `sessionStarted` callback receives a session object with two separate fields. `session.pin` is the PIN for the agent to join, while `session.sessionId` is the unique session ID.

The Cobrowse SDK API reference in the partner-built Zoom plugin, part of Anthropic's knowledge-work-plugins repository, shows the handler on a `ZoomCobrowse` instance named `cobrowse`:

```javascript
cobrowse.on('sessionStarted', (session) => {
  // session.pin - PIN for agent to join
  // session.sessionId - Unique session ID
});
```